# No need to convert every attachment to one format

A quality-control app at a furniture factory collects photos from disk, reference pictures hosted on the web, base64 strings from a tablet, and spec sheets already uploaded to the Claude API. Its Rust developer began writing a converter to force all of them into a single form.

The Anthropic Rust SDK (beta) builds images and documents from any of four origins: bytes, a URL, base64 data, or an uploaded file.

```rust
let photo = tokio::fs::read("chair.png").await?;
let local = ImageBlockParam::from_bytes(photo, Base64ImageSourceMediaType::Png);
let hosted = ImageBlockParam::from_url("https://example.com/photo.jpg");
let encoded = ImageBlockParam::from_base64("iVBORw0KGgo=", Base64ImageSourceMediaType::Png);
let spec = DocumentBlockParam::from_file_id("file_abc123");
```

`from_bytes()` and `from_base64()` also take a media type, here `Base64ImageSourceMediaType::Png`. `from_url()` needs the address, and `from_file_id()` needs the uploaded file's ID. Each block is then converted with `.into()` inside `MessageParam::user([...])`.